Claude Science, Anthropic's beta application for life science, has two stated design goals in Anthropic's Claude Science product guide. The first concerns location: it is built to run next to the scientist's data. The second concerns output: the results it produces are meant to be ones that can be traced, reproduced, and defended.